**Does the Python SDK know about async tools?**

*I'm new to the Claude API and a coworker mentioned "async tools" and some kind of wait tool. I can't find them in the Python package we have installed. What are the actual names, and which version do I need?*

Async tools came to the Anthropic Python SDK in version 2.19.0, released on 2026-12-09, so upgrade if your installed package is older. That release added three pieces. Tool results gained a `status` field. The wait tool that your coworker meant is named `wait_20261101`. The third addition was `capabilities.async_tools`. The same version also extended Managed Agents, which gained `async_tools` on sessions and deployments.